An overnight agent job on Claude Managed Agents (beta) can sit stalled forever once a tool call is held for approval, unless some client responds to the call or interrupts the session. With async tools, the agent keeps doing its other work while that one call waits. Auto-approving in code is no real fix, because each held call should be reviewed before it is allowed. Granting every request unseen by a person makes the setup equivalent to `always_allow`, the policy that runs calls without approval.